**HTTP 403 when changing a member's Plugin**

An attempt to roll back or pin a member-owned Plugin through the Claude Enterprise Plugins API is rejected with HTTP 403. Ownership is the deciding condition: the Plugin must belong to the organization, as in an `owner` value of `{"type": "organization"}`. That restriction is part of Update Plugin (`POST /v1/organizations/plugins/{plugin_id}`), the endpoint that sets which stored version members are served.